A backend developer at a furniture retailer wrote a script that fetches his agent's whole configuration, edits one sentence of the prompt, and sends everything back. He did it for fear that anything left out of the request would be wiped.

With Update Agent in Claude Managed Agents (`POST /v1/agents/{agent_id}`, beta header `managed-agents-2026-04-01`), resending everything is unnecessary. Every body parameter is optional. Leaving out a configuration field such as `name`, `system`, `model`, `tools`, `skills` or `metadata` preserves its current value. This body changes the system prompt and nothing else:

```json
{
  "system": "You help customers choose furniture and track deliveries."
}
```

Omitting a field differs from sending null. Omission keeps the value, while null clears fields such as `system` or `tools`. The fields `name` and `model` cannot be cleared at all.